A settings screen in a community-theater ticketing tool lets the admin type a limit of 5 dollars for each agent run. The Rust code passes that number straight through as `"5"`, and the developer asks whether it is right.

It is off by a factor of a hundred. A Claude Managed Agents budget, the spending cap on a session, takes its amount as a string in cents. `"5"` would be five cents; five dollars is `"500"`, and `"2500"` is $25.00. In the Anthropic Rust SDK (beta types):

```rust
use anthropic::types::beta::{BetaCurrency, BetaMonetaryAmount};

// $5.00
let small = BetaMonetaryAmount::builder().amount("500").currency(BetaCurrency::Usd).build();
// $25.00
let large = BetaMonetaryAmount::builder().amount("2500").currency(BetaCurrency::Usd).build();
```

The tool should multiply the admin's dollars by 100 and pass the result as a string. The amount then goes into `.budget(BetaManagedAgentsBudget::limit(cap))` on `SessionCreateParams` when the session is created, because a budget can't be added afterward.